Scope, availability and limitations are the key details that belong in an announcement of a feature or product launch. Around them go a statement of what was launched, the reason it matters, the metrics for success, the plan for rollout and the channels for feedback. Claude is given this outline for launch announcements by the stakeholder-update skill in Anthropic's Product Management plugin.